**`maximum of 2 non-archived certificates`**

The MCP tunnel setup component in Claude Enterprise logs this message with status 400 when a tunnel already holds its limit of 2 certificates. Make room for the new certificate authority (CA) by having an Owner revoke a certificate that isn't in use. Revocation takes effect at once: requests fail on any install that still uses the revoked CA, until an Owner adds it again or you replace it.